A dynamic endpoint leaves some MCP directory entries with no fixed `url` that a Cowork plugin could match against. The way around this is to give the server, in the plugin's MCP config, the same name that the directory entry uses. A matching name counts just as a matching URL would. The create-cowork-plugin skill in Anthropic's knowledge-work-plugins repository describes this name-based referencing under the heading "Directory Servers Without a URL".